Three deadlines are possible for relocating ineligible customers' traffic on covered Claude models: before you accept, immediately if you accepted earlier, or, for a model with a later date from Anthropic, by that date. The urgency comes from how zero data retention (ZDR) behaves on Microsoft Foundry, Amazon Bedrock, and Claude Models on Google Cloud (Google managed). There it can extend to an entire subscription, account, or project, and it can switch on at any point after acceptance of the Platform Zero Data Retention terms.